**Asking many questions about one long document with the Claude API**

A developer with a 50-page legal agreement and a series of questions wants the agreement cached while each question stays fresh. The layout that achieves this puts the document in the system message, after an instruction block, and leaves the question in the user message, outside the cache. Everything in `system` is cached as one prefix because its last block carries `"cache_control": {"type": "ephemeral"}`. This is prompt caching with an explicit breakpoint, shown with the Python SDK:

```python
client = anthropic.Anthropic()

response = client.messages.create(
    model="claude-opus-5-6",
    max_tokens=1024,
    system=[
        {"type": "text", "text": "You analyze legal documents."},
        {
            "type": "text",
            "text": "[Insert full text of a 50-page legal agreement here]",
            "cache_control": {"type": "ephemeral"},
        },
    ],
    messages=[{"role": "user", "content": "Summarize the termination terms."}],
)
```